A student on a coding course wants to type `/review` in Claude Code and have her checklist run. She cannot find a place to register the name and suspects that a configuration header is mandatory.

The filename supplies the name. As the command-development skill in Anthropic's plugin-dev plugin shows, slash commands are Markdown files with the `.md` extension, so `.claude/commands/review.md` defines `/review`, and `deploy.md` in the same directory defines `/deploy`. Basic commands need no frontmatter, so her checklist alone is enough.

If she later wants configuration, she can add YAML frontmatter, a block of settings between `---` lines at the top of the file:

```markdown
---
description: Review code for security issues
allowed-tools: Read, Grep, Bash(git:*)
model: sonnet
---

Review this code for security vulnerabilities...
```

The skill marks `.claude/commands/` as a legacy format that loads identically to `.claude/skills/<name>/SKILL.md`.